Tunnel routes, the name and internal URL pairs under `gateway.config.routes` in a Claude Enterprise MCP tunnel's Helm `values.yaml`, should lead only to MCP servers that require OAuth and, if sign-in needs it, to the authorization server of those MCP servers. The authorization server gets a route in two cases: it is inside your network, or its source-IP allowlist blocks Anthropic. With that route in place, OAuth sign-in can go through the tunnel.